**`add_clock`: a Python helper for Claude API agent loops**

`add_clock` appends the elapsed time, measured against `TIME_LIMIT` (60 seconds in the Claude Cookbook's latency example), to the end of a user message. If the message's last content block is a `tool_result`, the clock goes into that block's content. Otherwise it becomes a new text block. The loop calls the helper on `history[-1]`, the newest message, and on nothing older.

```python
def add_clock(message, seconds):
    """Adds the elapsed time, against the limit, to the end of a user message"""
    clock, last = f"elapsed {seconds:.0f}s / {TIME_LIMIT}s", message["content"][-1]
    if last["type"] == "tool_result":
        last["content"] += f"\n\n{clock}"
    else:
        message["content"].append({"type": "text", "text": clock})

task_start = time.perf_counter()
while True:
    add_clock(history[-1], time.perf_counter() - task_start)  # the newest message only
    ...
```